To fetch a Claude Enterprise organization's daily activity from September 1, 2026 onward, send a GET request with a bearer token and a start date:

```bash
curl -G https://api.anthropic.com/v1/organizations/analytics/summaries \
    -H 'anthropic-version: 2026-10-21' \
    -H "Authorization: Bearer $ANTHROPIC_API_KEY" \
    -d 'starting_date=2026-09-01'
```

The API key travels in the `Authorization` header and needs the `read:analytics` scope, while the `anthropic-version` header can be dropped because it is optional here. This curl command calls the Claude API's beta Get Activity Summaries endpoint.